A medical writer, short on time, asks for the finished protocol even though the operations part was never drafted. She gets an error message and no document. The clinical-trial-protocol skill in Anthropic's healthcare plugin (anthropics/healthcare) tells Claude, in its concatenation step, to read `waypoints/02_protocol_metadata.json` and to show an error and exit if `step_4_status` is not "completed":

```
Error: Step 4 must be completed before concatenation.
Phase 4 status: [current status]

Please complete Step 4 to generate final protocol sections (9-12).
```

The same stop applies if `02_protocol_foundation.md`, `03_protocol_intervention.md` or `04_protocol_operations.md` is missing; that message asks the user to ensure Steps 2, 3 and 4 are completed. Concatenation generates no content, so she has to finish Step 4 and then run the final step again.